# Minimum `max_tokens` value for the Message Batches API

The Message Batches API requires each Messages request in a batch to have `max_tokens` of at least `1`. A value of zero, which is used for cache pre-warming, returns a validation error:

```json
{ "max_tokens": 0 }
```

Pre-warming is unsupported here because an ephemeral cache entry written during batch processing would likely expire before the follow-up request runs.